**I assumed that moving to Workload Identity Federation means writing my own refresh loop for Claude API tokens, probably a background timer. Is that right?**

No, the Anthropic SDK does that work. Workload Identity Federation exchanges a JWT from your identity provider for a short-lived Anthropic access token, and the SDK owns the whole cycle. It attaches the token to each request and repeats the exchange ahead of expiry.

Your part is small: build the client without an API key, then make Claude API calls the way you normally would. A timer in application code would duplicate what the SDK already handles.

The underlying token-exchange HTTP request, `POST /v1/oauth/token`, is worth calling by hand in two situations: when you are debugging, or when you work in a language that has no SDK support.